**I'm writing an IAM policy for Claude Platform on AWS and want to point at one workspace. Can I leave the region blank in the ARN, and where does the ID come from?**

Fill the region in. Workspace ARNs on Claude Platform on AWS always carry one, and it equals the region to which that workspace is bound. The format is:

```text
arn:aws:aws-external-anthropic:{region}:{account-id}:workspace/{workspace-id}
```

For `{workspace-id}`, use the tagged workspace ID, the value that begins with `wrkspc_`. If your application already calls the API, you have it: the `anthropic-workspace-id` request header carries that identical value. Copy it from there into the ARN's resource segment, after `workspace/`, and keep the `wrkspc_` prefix.